**Bug report or expected? My own Claude account gives one `sub` locally and another on the live site.**

*Local development uses our test OAuth app and the live site uses the production one. I thought `sub` was a global Anthropic user ID.*

That's expected. In Sign in with Claude, which is in beta, the ID token's `sub` claim identifies a person within a single OAuth app. Sign in to the test app ten times and you'll see one unchanging value, and the production app likewise has a stable value of its own. The two differ because every app gets a different `sub` for the same person, even when one developer owns both apps. Compare a `sub` only with values that the same OAuth app received.